**Using PagerDuty in a thread that was already running**

An incident discussion with Claude may be under way when an admin finishes connecting PagerDuty to Claude Tag. To bring the service into that ongoing thread, a person should name it in the request, for example "@Claude use PagerDuty to check the on-call schedule." Starting a fresh thread in a channel with the connector on avoids that step, because the PagerDuty connector is picked up automatically there.